**Tax calculations in lbo-model**

Anthropic's lbo-model skill, part of the model-builder agent plugin in the anthropics/financial-services GitHub repository, names tax calculations as a common problem area in leveraged buyout (LBO) models. It says a tax formula should reference only the relevant income line and the tax rate. The formula should not reference unrelated sections, and debt schedules are its example. The skill also says to consider whether losses create tax shields or are simply ignored.